**Question:** A teammate claims that the Microsoft Foundry version of Claude launched as a stripped-down chat endpoint with no caching or file support. True?

**Answer:** No. When Claude in Microsoft Foundry launched on November 18, 2025, it gave access to the full Messages API. The announcement named these features:

- extended thinking
- prompt caching, in both the 5-minute and 1-hour durations
- PDF support
- the Files API
- Agent Skills
- tool use

Caching and files were therefore both covered at launch. The offering brought Claude models to Azure customers, with Azure billing and OAuth authentication. Feature status can still differ by platform: when structured outputs left beta on the Claude API on January 29, 2026, they remained in beta on Microsoft Foundry.